**Q: Is there a way to add system-level instructions to a Claude Managed Agents session after it has started?**

Send a `system.message` event. It appends 1–1000 text items of guidance to the session's system context, while the agent's `system` field stays fixed for the session. If the session is waiting on `requires_action`, the event is accepted only trailing a tool result in the same request.

It works only on models that support mid-conversation system messages. The Managed Agents inventory in Anthropic's launch-your-agent repository, refreshed against the docs on 2026-09-21, listed Claude Fable 5.1, Mythos 5.1, Fable 5, Mythos 5, Opus 5.5, Opus 5 and Opus 4.8. Other primary models reject it.